# How to set up Claude Science in an organization with zero data retention

Claude Science, currently in beta, adds tools for scientific research to Claude. If your organization has zero data retention (ZDR) for Claude Code, Claude Science is unavailable in chat, and members reach it through Cowork tasks on their own computers instead.

**Check first.** The Cowork route is closed if the organization also has HIPAA compliance enabled, or if it uses a customer-managed encryption key for only some workspaces. When a customer-managed key covers the whole organization, extra steps and limits apply. ZDR does not cover Cowork sessions.

**Owner steps**

1. Confirm that Cowork is on.
2. Open **Organization settings > Claude Science** and select **Set up**.
3. Turn on **Members' computers**.

**Member steps**

1. Add **Claude Science** from **Plugins** or **Customize** in the sidebar. Skip this step if an Owner already installed it for you.
2. Start a Cowork task in the Claude desktop app, version 19.28495.1 or later.

**Optional: open up research sites.** Using PubMed, UniProt, and other research sites in Cowork takes two more Owner actions, in this order:

1. Turn on **Allow network egress** in **Organization settings > Capabilities**.
2. Add the sites from **Science sites** in **Organization settings > Claude Science**.

Each site added this way joins the organization's allowed domains. Claude can then send data to those sites, and some of them can pass that data on.